Merchandising and planning systems is a dimension of the readiness matrix in Anthropic's Enterprise AI Transformation Guide for Retail, which retailers use to score themselves from 1 to 6 before starting AI pilots. Planning that is spreadsheet-driven and relies on tribal knowledge scores 1-2. Centralized planning tools with historical analytics score 3-4. AI-augmented demand forecasting together with automated replenishment scores 5-6, the level that the matrix calls "Transformation ready."